**How do I get an inventory of every plugin in our Claude Enterprise org, including the ones employees made for themselves?**

Call `GET /v1/organizations/plugins` in the Plugins API. A single listing covers both places a plugin can live: the marketplaces your organization owns and the personal marketplaces that belong to individual members. Results are sorted by `created_at` in descending order, so the most recently created plugins come first.

The request needs an Enterprise Admin API key with the `read:plugins` scope. The Plugins API is offered to Claude Enterprise organizations only. Claude Platform (Claude Console) organizations can't use it, and neither can organizations that have HIPAA readiness enabled.